**Test setup** is the Claude Console button that checks a Google Cloud bucket built for Enterprise Frontier Safeguards (beta) customer-owned storage. After applying `customer-bucket-setup-gcs.tf`, allow 10 minutes for the grants to take effect, click it, and wait for **Ready**. Admin API users activate the bucket after the same delay. Keep the entire Terraform folder and the apply command, because the Console stops showing the command once the test passes or the bucket is activated.